**I want to look up ported numbers and SIP trunks through Zoom's API, but I can't tell which group they're filed under. Where should I look?**

Look under the Setting tag of the Zoom Number Management API. The Zoom plugin's reference in `anthropics/knowledge-work-plugins` lists four operations there, all of them GET requests. `/number_management/ported_numbers/orders` lists ported numbers (`Listportednumbers`), and adding an order ID, as in `/number_management/ported_numbers/orders/{orderId}`, returns ported number details (`Getportednumbersdetails`). `/number_management/sip_groups` lists SIP groups (`ListSIPgroups`). For trunks, `/number_management/sip_trunks` lists BYOC SIP trunks (`ListBYOCSIPtrunks`). The tag has no POST, PATCH or DELETE operations in that inventory.